**A URL like `https://oidc.eks.us-west-2.amazonaws.com/id/...`**

When EKS pods federate to the Claude API with projected tokens, the federation issuer in Workload Identity Federation is registered with a value such as `https://oidc.eks.us-west-2.amazonaws.com/id/6FA42E7BFDE8549CB...`. No two clusters share this value, so look it up for the specific cluster that runs the pods. It is the cluster's OIDC issuer URL, and the AWS CLI returns it through `aws eks describe-cluster`:

```bash
aws eks describe-cluster --name <cluster-name> --query "cluster.identity.oidc.issuer" --output text
```